**Where do the model and system prompt live in Claude Managed Agents?**

*I'm used to passing a model and system prompt along with every request. Do I redefine all of that for each run here too?*

You don't need to. In Claude Managed Agents those settings belong to the agent config, which holds four things: tools, skills, model and system prompt. An agent config is reusable, so one definition can serve many sessions (a session is a single run of the agent). It is also versioned. A support-triage agent, for example, can be defined once and then run each time work arrives. The sandbox is the one piece described elsewhere: it has its own environment config, which you supply alongside the agent config.